**`LoggingMessageNotification` (MCP, deprecated)**

`LoggingMessageNotification` is the Model Context Protocol (MCP) JSON-RPC notification that passes a log message from the server to the client. Its `method` is `notifications/message`, its `jsonrpc` field is `"2.0"`, and its `params` field is required and has the type `LoggingMessageNotificationParams`. The type is deprecated as of protocol version 2026-07-28.

```ts
interface LoggingMessageNotification {
  jsonrpc: "2.0";
  method: "notifications/message";
  params: LoggingMessageNotificationParams;
}
```